"I know who buys it and I know what it does, but I can't figure out the pitch." That is the complaint of a founder selling a collapsible dog bowl to hikers. She also dreads reformatting every ad for each place it will run.

Runway's listing on the Claude Marketplace describes a feature for this, which it calls creating from a brief. The user describes the product and the audience. Runway Agent, the Claude-powered agent inside the Runway Creative platform, then finds the angle and, according to the listing, builds ads, product videos and social posts sized for every placement. The founder's part would be the description: a collapsible bowl, aimed at people who hike with dogs. By Runway's account, both of her sticking points, choosing the angle and fitting each placement, fall to the agent.